Before giving a Claude Managed Agents agent its own identity on an MCP server, check four things. Has your organization requested and received access to the beta? Does the server's documentation confirm support? Is the server declared on an agent that uses it? Can you create vaults and credentials in the workspace where the agents run? A yes to all four covers the prerequisites for workload authorization grants (WAG) on the Claude API.